The Canopy build plan in Anthropic's archived `riv2025-long-horizon-coding-agent-demo` repository describes three build outputs for the sample app. Running this command in `frontend/` produces the `dist/` folder:

```bash
npm run build
```

The Lambda handlers are bundled by esbuild, a step that the AWS Cloud Development Kit (CDK) handles. The CloudFormation template comes from:

```bash
cdk synth
```

Deployment goes through CI/CD, where GitHub Actions runs `cdk deploy` and an S3 sync.